A memory, in Claude Managed Agents, is one text document inside a memory store, the beta resource that lets an agent carry information across sessions. Every memory is addressed by a path, such as `/formatting_standards.md`. Developers can read and edit a memory directly through the API or in the Claude Console, which makes it possible to tune, import and export what the agent remembers.